# Reference Card: Which Tool Events Need a Reply During a Workflow Run

Agents in a Claude Managed Agents workflow run (beta, header `managed-agents-2026-04-01`) call three kinds of tools. A workflow run is the execution of a program that the session's agent wrote, and each of its agents works in a separate session thread. The field `evaluated_permission` on a tool event tells the client what to do.

| Event | Tool kind | `evaluated_permission` | Client action |
| --- | --- | --- | --- |
| `agent.custom_tool_use` | Custom | `allow` | Run the tool and return its result. |
| `agent.custom_tool_use` | Custom | `ask` | Send the decision, then run the tool only if approved. |
| `agent.custom_tool_use` | Custom | Anything else | Don't run it. |
| `agent.tool_use` | Built-in | `ask` | Answer the confirmation request. |
| `agent.mcp_tool_use` | MCP | `ask` | Answer the confirmation request. |

In Python, the decision for a custom tool call has this shape, with `"deny"` as the other value of `result`:

```python
{"type": "user.tool_confirmation", "tool_use_id": event.id, "result": "allow"}
```

**A shortcut to avoid.** If your agent's built-in or MCP tools ask for confirmation, the loop needs a branch for the last two rows. A branch that approves everything empties the policy of meaning, because `always_ask` would then act the same as `always_allow`.

**Timing.** Session status is a poor trigger for replies. While a run is running, expect the session to read `running` even when all of the run's threads are quiet. The switch to `idle` with `requires_action` comes only when a thread waits on your client and no thread is working. A thread can therefore be blocked on a custom tool with the session still `running`, so answer each `agent.custom_tool_use` the moment it arrives.